A first reply to a usage question should answer directly or link to documentation, walk through steps if the question is more complex, and invite follow-up questions:

```
Great question! [Direct answer or link to documentation]

[If more complex: "Let me walk you through the steps:"]
[Steps or guidance]

Let me know if that helps, or if you have any follow-up
questions.
```

A first reply to a defect report has a different job: recognize the specific impact, name the logged priority, share any workaround, and promise an update inside the service-level (SLA) timeframe. These are the How-to and Bug auto-response templates of the ticket-triage skill in Anthropic's customer-support plugin.